**`/permissions` views (Claude Code 2.1.318)**

`/permissions` in Claude Code had three of its views moved to the standard dialog in version 2.1.318: the rule details, the built-in rules and the delete confirmation. The switch changed what a double Ctrl+C does in them. Pressing it twice there now goes back or cancels, where it previously quit.